**What's the right order on Kubernetes: roll out the chart first and add the gateway key afterward, or the reverse?**

Key first. For self-hosted Claude Managed Agents, store the model gateway's key in the `cma-server-upstream` Secret before you run `helm install` or `helm upgrade`. A new server pod doesn't start while the Secret lacks the key, so if you deploy the chart first, the new pods can't come up.

Check the Secret's name before you edit it. If your server values file has `earlierNames: true`, the Secret goes by a different name, and the key belongs there. This ordering applies to Kubernetes installs. In the Docker Compose stack, you pass the key's environment variable to the server instead.